A pharmacy-software company mirrors Claude usage into an internal catalog and wants to gray out entries that no longer exist upstream. Its developer wrote one rule for everything, "mark as gone when a deletion date appears", and cloud sessions never get marked.

Deletion looks different for the two kinds of record in the Compliance API. A chat that a user deletes in claude.ai stays in the list with `deleted_at` populated, although its content is no longer returned. A deleted remote session, meaning a session in the cloud, disappears from the list entirely, and the messages endpoint answers 404 for it.

The catalog needs two rules. For chats, it reads `deleted_at`. For remote sessions, it watches for entries that stop being listed or that return 404. Anyone who needs the content after deletion has to export it at ingest time, because the API cannot return what was already deleted.